**A contractor's hand-written Claude streaming client only looks at deltas and the final event. Is it complete?** *It calls the Messages API over HTTP with `"stream": true`, and the demo prints text fine.*

It skips most of the stream's structure. A direct API integration needs to handle the events itself, and a response consists of:

1. A `message_start` event.
2. Potentially multiple content blocks, each with a `content_block_start`, potentially multiple `content_block_delta` events and a `content_block_stop`.
3. One or more `message_delta` events.
4. A `message_stop` event.

A one-block greeting hides the gaps, such as missing block boundaries and the stop reason, which arrives in `message_delta`. The stream might contain `ping` and `error` events as well. Anthropic's guidance is to use the client SDKs for streaming mode, so ask whether the hand-written client is needed at all.